Anthropic's nonprofit plans for Claude changed in three ways during the year before October 26, 2026. Anthropic expanded them to the same models offered in its standard Team and Enterprise plans. It lowered the Team plan minimum so that organizations with as few as two people could use it. It also included Claude Code in nonprofit plans at no additional cost.